The seating-plan generator that Amara Okafor wrote for wedding venues has a test suite, and she wants one test for what happens when an experimental Claude capability is switched on under a wrong name. She needs to know which outcome to assert.

Experimental features of the Claude API, called betas, are enabled by naming them in the `anthropic-beta` request header. If a name is invalid, the API rejects the request with HTTP `400`, and the error type in the body is `invalid_request_error`. A real beta that her organization has no access to produces the same `400` and the same type.

Her test can send these headers on purpose:

```http
POST /v1/messages
Authorization: Bearer YOUR_API_KEY
anthropic-version: 2026-10-21
anthropic-beta: invalid-beta-name
content-type: application/json
```

With an otherwise normal request body, it should expect status `400` and `"type": "invalid_request_error"` inside the response's `error` object.